**How to run the Claude Managed Agents × CopilotKit finance assistant locally**

The finance assistant is a chat app in the `managed-agents/copilot-kit-ag-ui` directory of anthropics/claude-quickstarts. These steps lead to a first conversation.

**1. Check the prerequisites.**

- Node must be version 22 or newer.
- The `ant` CLI, which provisions the agent, must be 2.0 or later. It installs with `brew install anthropics/tap/ant`.
- Anthropic API credentials need the Managed Agents beta. Export `ANTHROPIC_API_KEY` in the shell or use an `ant auth login` profile; the SDK and the CLI find either one on their own.
- The organization needs 30-day data retention, since `claude-fable-5` is not available under zero data retention.

**2. Choose a guided or a manual setup.** The fastest route is one command from the project directory:

```sh
claude "walk me through setting up this demo"
```

Claude Code reads the project's CLAUDE.md and takes you through prerequisites, provisioning and the first conversation.

**3. For a manual setup, run three commands.**

```sh
npm install
ant apply agents environments
npm run dev
```

The first installs all workspaces. The second is a one-time step that creates the environment and the agent. The third starts the dev servers, with the runtime on port 8787 and the web app on port 5173.

**4. Ask something.** Open http://localhost:5173 and try: "If I invest $500/month at a 7% annual return, what will I have in 20 years?"

Three more scripts are available afterward. `npm run build` writes the frontend to `web/dist`, `npm start` launches the production server with the API and the built frontend on one port, and `npm run typecheck` checks types in both workspaces.